**Q: I'm tracing MCP traffic for sampling with tools and see `tools/call` three times with different ids for what I thought was one operation. Bug?**

That matches the illustrated sampling-with-tools flow in Model Context Protocol version `2026-07-28`. The client sends `tools/call` with id 1. The server needs LLM output, so it answers with an `InputRequiredResult` containing a `sampling/createMessage` request with messages and tools. The client sends `tools/call` again with id 2, returning the LLM's `tool_use` response. The server runs the tools and replies with another `InputRequiredResult` holding the history, tool results and tools. A third `tools/call`, id 3, returns the final response. Each round uses a new id, and the LLM's result travels in `inputResponses`. Sampling is deprecated in this version, so new implementations SHOULD NOT adopt it.